To sign a bearer token for Zoom Scribe in Node, compute an issued-at time 30 seconds before the current Unix time, add `60 * 60` seconds to it for the expiry, and sign with `HS256`. The header is `{ alg: 'HS256', typ: 'JWT' }` and the payload is `{ iss: apiKey, iat, exp }`, each passed through `JSON.stringify`:

```js
const iat = Math.round(Date.now() / 1000) - 30;
const exp = iat + 60 * 60;
return KJUR.jws.JWS.sign(
  'HS256',
  JSON.stringify({ alg: 'HS256', typ: 'JWT' }),
  JSON.stringify({ iss: apiKey, iat, exp }),
  apiSecret,
);
```

`KJUR` is imported from `jsrsasign`. These lines form the body of `generateJWT(apiKey, apiSecret)`, the example given by the Scribe skill of the partner-built Zoom plugin in anthropics/knowledge-work-plugins.